**Q: Hi! Slightly nervous about staging the wrong things. Which pieces of an eval from `/claude-api build-eval` go into git, and how does the "with transcripts" version differ?**

The recommended commit has four parts:

1. The runner, which runs your Claude app against each input.
2. The inputs, meaning the example cases.
3. The grader, which scores each output.
4. The `.claude/hillclimb/<flow>/` directory, with `traces/` left out (`<flow>` is the flow you evaluated).

"Commit the eval and transcripts" contains those same four parts and adds `traces/`, the directory of run transcripts. Nothing else differs between the two. Pick the larger one only when the transcripts are evidence you want kept in the repo.